Submitting a conclusion on a review case in the Claude platform's beta Compliance API is a one-way step: the response closes the case, and closed cases cannot be reopened afterwards. The conclusion is sent with a POST request to the case's path followed by `/respond`. That call is the Respond to Review Case endpoint.

```
POST /v1/compliance/review/cases/{case_id}/respond
```